# Finding the right file in the Claude Cookbooks summarization directory

The GitHub repository anthropics/claude-cookbooks includes a guide titled "Summarization with Claude". Its README describes it in one sentence: "Explore Claude's ability to summarize and synthesize information from multiple sources using various techniques." Everything belonging to the guide is under `capabilities/summarization`, and the file or folder to open depends on the reader's goal.

**To work through the tutorial,** open `capabilities/summarization/guide.ipynb`. This notebook is the main tutorial of the summarization guide.

**To look at the data,** go to `capabilities/summarization/data/`. The files in that folder serve two purposes, examples and testing.

**To find the evaluation scripts,** go to `capabilities/summarization/evaluation/`. The scripts stored there use a tool called Promptfoo.

**To learn how to run an evaluation,** read `capabilities/summarization/evaluation/README.md`. The evaluation instructions are in that file, and the README at the top of the summarization directory only points to it.

Consider a developer who wants to study how Claude combines material from several sources into a summary and then try the guide's evaluation. That developer would read `guide.ipynb` for the tutorial, check `data/` for the example and test files, and turn to `evaluation/README.md` for instructions on the Promptfoo-based scripts in `evaluation/`.

A reader whose task is something other than summarization can move up one level to `capabilities`, where `capabilities/README.md` lists other guides, including "Classification with Claude" and "Retrieval Augmented Generation with Claude".